**I stripped beta headers from my hand-rolled Files client. Anything to put back?**

*We call the Claude API over plain HTTP. Since the Files API left beta I removed its header everywhere. One request lists files for a Managed Agents session using `scope_id`. Does it need special treatment?*

Yes, that one does. A session-scoped file listing, meaning a file list filtered by `scope_id` for a Claude Managed Agents session, must send this header on raw HTTP:

```
anthropic-beta: managed-agents-2026-04-01
```

That value is the Managed Agents beta header, not the old Files one. Removing `files-api-2025-04-14` was fine, because the Files API is out of beta and needs no header of its own; requests that keep the old value still work but get the old beta response shapes.